Ana manages marketing for a children's book club sold through Subbly. For a spring push she wants new subscribers to get their first box at a reduced price, she wants a separate code that adds a free bookmark to an order, and she needs to switch off last winter's expired offer.

The Subbly Ecommerce Toolkit, a plugin listed in the Claude marketplace, includes `subbly-coupons` for this. The component creates, changes and retires Subbly coupons and discount codes. Its description lists percent or amount off, first box free or discounted, free shipping, free gift products with an order, and limits on who can use a code. Ana's reduced first box is the discounted-first-box option, the bookmark is a free gift product, and turning off the winter offer is retiring a coupon.